**Q: Archive is just a soft hide, right? I figured we could restore the old beta MCP tunnel if the new one misbehaves.**

Archiving an MCP tunnel in Claude Enterprise is permanent, so don't treat it as a fallback. When you replace a tunnel marked "This is a beta tunnel," archiving comes after the old install is stopped. Ask the Owner (Owner or Primary Owner) to open the tunnel with the old domain and select **Archive** in its three-dot menu. Checking the domain is how the Owner avoids archiving the replacement, which has a new domain. No token cleanup comes first, because the old tunnel has no connect or setup tokens to revoke.